**Glossary: measurement terms in Claude advisor and coding-agent results**

These entries explain the vocabulary of Anthropic's internal agentic-coding benchmark, in which Claude models work on 370 repository tasks and the repositories' own tests decide the grade.

**Advisor call.** A request that the executor, the model doing the task, makes to a second model for advice. In this benchmark an advisor call uses no prompt cache and is priced from its recorded tokens.

**Agent-loop request.** One of the requests an agent sends as it works. Its prior prompt is priced as a cache read and its new tokens as a 5-minute cache write.

**Cost per attempt.** The unit for every dollar figure, computed at list prices in the way a customer's organization is metered. For example, Claude Opus 5.5 at its default `medium` effort cost under two thirds as much per attempt as Claude Fable 5.2 at `medium`.

**Critical path.** The chain of steps a task must wait on. Consultations sit on it: a pairing's latency cost was about one or two additional frontier-model calls per task.

**Requested and received consultations.** Two separate counts, because a consultation may not complete. Claude Opus 5.5 at `high`, advised by Claude Fable 5.1, requested 1.39 per attempt and received 1.35.

**Re-run and kept attempts.** In that pairing, 279 attempts had the advisor turned away under load and were run again. Attempts in which a consult timed out stayed in the results.

**Setup-check failure.** The reason some runs score fewer than 370 tasks. Claude Fable 5.2 at `medium` scored 369 of 370 for this reason, and that result is a single run.